**To observe without blocking in Inference hooks, I should leave Enforce verdicts off, correct?**

No, that gives you no data. With **Enforce verdicts** off, Claude Enterprise never contacts your AI security server (the endpoint that returns allow or deny verdicts), and nothing is inspected. The observe-only state is shadow mode, and it takes two settings together. Under **Failure handling**, set **Mode** to **Shadow mode**. Then turn **Enforce verdicts** on, since that switch is what makes prompts flow to your server. Set the mode first so that nobody is blocked in between. Once both are in place, the Inference hooks settings page shows a badge reading **Shadow mode — not blocking**. A change to **Enforce verdicts** takes about a minute to reach every Anthropic server.